**Fixing a Zoom access token that lacks scopes**

When a token does not carry the scopes that a Zoom REST API call needs, the repair starts on Zoom Marketplace. The developer opens the app there, adds the missing scopes such as `meeting:write:admin`, and then requests a new access token that includes them. The Zoom plugin's `common-errors.md`, in Anthropic's knowledge-work-plugins repository, prescribes this sequence for the HTTP 401 response whose message reads "Invalid access token, does not contain scopes." and whose Zoom error code is `4700`.